**Q: We already run a pile of quality and security scanners. What problem is CodeRabbit supposed to solve that those don't?**

The pile is part of the problem, as Anthropic's case study on CodeRabbit describes it. Development teams need consistent code quality while delivery cycles speed up, yet their quality assurance is fragmented: it takes multiple specialized tools to cover different languages and frameworks. Security scanners add a second difficulty. They overwhelm teams with false positives, meaning warnings about things that are not real problems, while missing vulnerabilities that depend on context. CodeRabbit, a code review platform that uses Claude, addresses these problems with contextual feedback and with unified quality assurance that combines linting (automated style and error checks) and security tools.